**Q: I haven't pinned any model versions for Claude Code on Microsoft Foundry, because aliases always point to the latest model anyway. Right?**

That isn't how aliases work on cloud providers. Without pinning, Claude Code resolves a model alias to its own built-in default for that provider. This has two consequences: the default can lag behind the newest release, and it may be a model that isn't yet enabled in your account.

The same holds on Amazon Bedrock, Google Cloud's Agent Platform, and Claude Platform on AWS. To choose the versions yourself, set `ANTHROPIC_DEFAULT_FABLE_MODEL`, `ANTHROPIC_DEFAULT_OPUS_MODEL`, `ANTHROPIC_DEFAULT_SONNET_MODEL`, and `ANTHROPIC_DEFAULT_HAIKU_MODEL` to specific model versions. You then decide when your users move to a new model.